Testing a new Terraform module, a junior developer at a design agency wants only a handful of Slack workspaces back, enough to check that his outputs have the right shape. A teammate warns him that setting the limit to zero won't give him an empty list.

The teammate is right. In the Anthropic Terraform provider (public beta), the `anthropic_beta_claude_tag_slack_workspaces` data source lists the workspaces set up in Claude Tag, and its optional `max_items` argument is a number giving the maximum number of items to fetch. If `max_items` is unset or 0, all items are fetched.

For a small sample he sets a positive number:

```hcl
data "anthropic_beta_claude_tag_slack_workspaces" "sample" {
  max_items = 5
}
```

The read-only `items` list then holds at most five workspaces. When he wants the full list, he can delete the line or change it to 0.